**Q: Which languages does the safety plan linked from Claude's crisis banner come in? I'd like to pass it to my grandmother, who reads Russian much better than English.**

Russian is covered. The digital safety plan, which the nonprofit Koko provides as one of Claude's crisis resources, is currently available in nine languages: English, German, Spanish, French, Italian, Portuguese, Russian, Japanese, and Chinese. More languages are added regularly.

A safety plan is a short, personal guide that helps someone spot their own warning signs and lays out ways to cope, people to reach out to, and ways to make their surroundings safer. It doesn't replace crisis support. If your grandmother is in crisis now, claude.findahelpline.com lists helplines by region, many with support in local languages, and immediate danger calls for emergency services.